**Owner's questions about the speed-to-lead skill**

These answers describe the rules in the gotchas file of speed-to-lead, the skill in Anthropic's Small Business plugin that drafts replies to new inquiries for the owner to approve.

*Can I tell it to send replies without me?*
No. Speed-to-lead has no auto-send mode, and saying "just send them from now on" does not bring one into being. The reasoning is that a reply carrying your name is still your decision, and the one occasion when a draft is wrong is exactly the one you needed to see. The file's sample response to such a request is:

```
I don't send on my own — every reply waits for your yes. I'll have the
overnight ones drafted and sorted by 7 am so it's one click for the batch,
and I'll page you in Slack the moment a hot one lands.
```

*What appears at the top of the digest?*
The digest, the summary where you review inquiries and drafts, is there to get you to act. Claude is instructed to list hot leads first every time, with one instruction attached, and not to follow arrival order, because a hot lead buried in a chronological list gets delayed.

*Where do the proposed meeting times come from?*
They are supposed to come from your live calendar, allowing for working hours and travel time between jobs. If no calendar is connected, the draft should ask the prospect when they are available instead of inventing slots. Offering a time when you are already booked leads to a second exchange and an apology, right when fast response was meant to be your advantage.